# Three kinds of text in a Claude Fable 5 agent run, compared

Extended or agentic conversations, meaning those with many tool calls and a large working context, can leave Claude Fable 5 writing text that is hard to follow. Typical symptoms are dense arrow-chain shorthand, deep implementation detail, mentions of thinking the user never saw, and overly technical phrasing. It helps to separate the places where text appears, because each has its own standard.

| Kind of text | Example | Standard |
|---|---|---|
| Notes between tool calls | A quick remark before the next command | Terse shorthand is acceptable |
| Message through a send-to-user tool | A drafted email, a code snippet, a progress figure, an answer to a mid-loop question | Shown exactly as written, without ending the turn |
| Final summary | The report after an overnight run | Written for someone who saw none of the work |

**The first and third rows** are governed by a communication-style addendum, a block of writing instructions added to the prompt that mitigates the readability problem. It has the final summary re-ground the reader: the outcome first, followed by the one or two things needed from them. Sentences are complete and terms are spelled out. Arrow chains, hyphen-stacked compounds and labels invented during the work are dropped. Every file, commit, flag or other identifier gets a plain-language clause of its own, and clarity wins when it conflicts with brevity.

**The second row** needs a tool, `send_to_user`, that a long-running asynchronous agent calls when the user must see something verbatim before the task ends. It is optional. Add it when the product experience depends on exact content or direct user interaction mid-task. An agent that merely narrates routine progress is typically served well enough by the model's own summaries.